A source of `default` in the beta Claude Tag API means that no settings level sets the value in question. It appears with `include_inherited=true`, under which every setting has a non-null origin, so a value that nobody has set is labeled rather than left null. The object whose members follow this rule is `BetaClaudeTagSettingSources`, which maps each Claude Tag setting to the level that supplies it.